**Q: Our owner just connected our Slack Enterprise Grid, which has about 350 workspaces. Will Claude Tag register all of them right away?**

Not all of them, and not at that exact moment. When an organization owner connects an Enterprise Grid, up to 200 of its workspaces are set up shortly afterward. "Set up" means that Claude Tag holds a settings record for the workspace, which gives it an ID in the Claude Tag API (beta, Claude Enterprise organizations only) and a place in the API's lists. With 350 workspaces, at least 150 fall outside that initial setup.

A single workspace is simpler: it's set up when an organization owner connects it. For a workspace that you own but that isn't set up, Claude's first use in it sets it up, as does your first Set Up Slack Channel request for one of its channels.